Two developers at a game-dialogue tooling company disagree about how to switch one studio back to ordinary handling on Claude Platform. One wants to edit the studio's user profile; the other wants to change the request routing.

The second is right about what ends zero data retention (ZDR): the company stops sending that end customer's requests with ZDR. Whether the profile changes is a separate question. The eligibility mark, `efs_edc_20261119` in the profile's `policy_attestations`, depends on Enterprise Frontier Safeguards. A studio that also has Enterprise Frontier Safeguards through the tooling company keeps its mark. Only a studio without it has the mark removed.

In that case, once the ZDR requests have stopped, the company updates the profile with `efs_edc_20261119` set to `null` and the `platform-efs-attestation-2026-11-05` beta in the `anthropic-beta` header.